**Q: Since our Primary Owner applied the unified HIPAA configuration, a new hire can't connect her github.com account, yet my Claude Code cloud sessions still clone repos fine. What's going on?**

Both results are expected. Applying the unified HIPAA configuration to a Claude Enterprise organization turns off the built-in GitHub integration at **Organization settings > Connectors**, so developers can't connect a github.com account. Accounts connected before the configuration was applied keep working for cloud sessions and cloud scheduled tasks, which can still clone and fetch with them. Those sessions and tasks can also push to non-public repositories in your organization's linked GitHub accounts, as long as the Claude GitHub App has access to the repositories. Your Business Associate Agreement doesn't cover data that leaves through GitHub.